**The agent exits immediately on a new build machine**

Viktor moves his code-migration agent to a freshly provisioned machine. He has asked for isolated command execution as before, but now the run ends at once with an error result.

His code uses the `sandbox` option of the Claude Agent SDK for TypeScript, and version 0.2.91 changed a default there. When `enabled: true` is passed, `failIfUnavailable` defaults to `true`. If sandbox dependencies are missing, `query()` emits an error result and exits. Before that release it silently ran unsandboxed.

Viktor can install the missing sandbox dependencies on the machine. If running without the sandbox is acceptable there, he can allow graceful degradation instead:

```ts
sandbox: { enabled: true, failIfUnavailable: false }
```

With that setting, missing dependencies no longer stop the query, and the agent may run without a sandbox.